Before statements are distributed to a fund's limited partners (LPs), each statement can be tied back to the fund's NAV pack, where NAV stands for net asset value. The work involves rebuilding the LP's capital account from the NAV components and raising a flag on every line that disagrees. Anthropic provides a skill for this purpose, named `nav-tieout`, inside the statement-auditor agent plugin of the anthropics/financial-services repository on GitHub. The file that defines it is `plugins/agent-plugins/statement-auditor/skills/nav-tieout/SKILL.md`.